Reconciling monthly usage for a podcast analytics service, a developer notices that the backend returned megabytes of download records to Claude, yet reported input tokens barely moved. It looks like a metering bug.

It is expected behavior, because those records answered programmatic tool calls. In programmatic tool calling on the Claude API, Claude's code invokes tools inside a code execution container, using tool version `code_execution_20260120` or later. Tool results from these calls do not count toward input or output token usage. What counts is the final code execution result, such as a printed list of top episodes, and Claude's response.

The work is still billed: programmatic tool calling uses the same pricing as code execution. To explain the month's cost, the developer looks at code execution pricing along with the tokens in the final outputs and replies.